Travellers point their phones at a restaurant menu in Lisbon, Seoul or Cairo and want the dishes explained in their own language. The developer of this travel app has chained a text-recognition library to a separate translation service, and dish names get garbled at the handoff.

One Claude model can cover both halves of the job. Current Claude models excel at image processing and at multilingual tasks, and all of them (Claude Fable 5.2, Claude Opus 5.6, Claude Sonnet 5.6 and Claude Haiku 5.5) accept text and image input and have multilingual capabilities. Their output is text, which is what the app displays.

The app sends the menu photo to the Claude API along with an instruction such as "List each dish and describe it in Spanish." Since diners are waiting at the table, latency matters: Claude Sonnet 5.6 (`claude-sonnet-5-6`) is rated Fast and Claude Haiku 5.5 (`claude-haiku-5-5`) Fastest.